The Files API on Claude Platform can be summarized as upload, download, reference and manage. Uploading puts a file in Anthropic's secure storage and yields a unique `file_id`. Downloading applies only to files that skills or the code execution tool created. Referencing means placing the `file_id` in a Messages request rather than re-uploading the content. Managing consists of three operations on stored files: list, retrieve and delete.